**Q: Is there anything in Anthropic's knowledge-work-plugins repo for working out whether my team has enough hours for what's on its plate?**

Yes. The Operations plugin in Anthropic's knowledge-work-plugins GitHub repository includes a skill called capacity-plan. Its job is to plan resource capacity, which it does through workload analysis and utilization forecasting. Utilization here means the share of a person's weekly hours that is allocated to work.

You invoke it as a slash command and follow it with a team or project scope:

```
/capacity-plan <team or project scope>
```

Replace the placeholder with whichever team or project you want analyzed. The plugin is designed primarily for Cowork, Anthropic's agentic desktop application, and it also works in Claude Code.